Teams wanting a worked example of an isolated environment for vulnerability-scanning agents can look at one in which gVisor isolates the containers for both agents and targets, outbound traffic is limited to the model API, and a Dockerfile pinned to one commit builds the target. Setup is done by `setup_sandbox.sh`. This reference sandbox is documented in the `README.md` of the demo harness, part of the repo that Anthropic published alongside its May 2026 guide "Using LLMs to secure source code."